**From a mounted file to a Claude reply in Python**

A weather-alert service has a token sitting at `/var/run/secrets/anthropic.com/token` in its EKS pod, with the path exposed as `ANTHROPIC_IDENTITY_TOKEN_FILE`. The developer's Python code needs to turn that file into authenticated Claude API calls.

The Anthropic Python SDK supports Workload Identity Federation (WIF) for this. `IdentityTokenFile` points at the projected token, and `WorkloadIdentityCredentials` combines it with the federation IDs. Both are imported from `anthropic`. The SDK reads the file and takes care of the token exchange and refresh.

```python
import os

import anthropic
from anthropic import IdentityTokenFile, WorkloadIdentityCredentials

client = anthropic.Anthropic(
    credentials=WorkloadIdentityCredentials(
        identity_token_provider=IdentityTokenFile(
            os.environ["ANTHROPIC_IDENTITY_TOKEN_FILE"]
        ),
        federation_rule_id=os.environ["ANTHROPIC_FEDERATION_RULE_ID"],
        organization_id=os.environ["ANTHROPIC_ORGANIZATION_ID"],
        service_account_id=os.environ["ANTHROPIC_SERVICE_ACCOUNT_ID"],
        workspace_id=os.environ.get("ANTHROPIC_WORKSPACE_ID"),
    ),
)

message = client.messages.create(
    model="claude-opus-5-6",
    max_tokens=1024,
    messages=[{"role": "user", "content": "Write a one-line frost warning."}],
)
```

The projected token must have the audience `https://api.anthropic.com`, and this path works only inside a pod.